**Q: Team plan admin. In the old Claude Science app I disabled "Allow members to access Claude Science work previously saved on their computer." Will importing stay disabled now that it's in Claude?**

Only until you first go through **Set up**. On Team, the setting **Allow members to add previous Claude Science app work** is on unless the admin had turned off that app setting, so yours is off for now. The first time you run **Set up** for Claude Science, though, it starts on regardless of the earlier choice. Turn it off during **Set up** if you don't want it.

This applies to Team organizations without HIPAA or FERPA compliance enabled, customer-managed encryption keys (CMEK), zero data retention for Claude Code, or an unsupported data and compliance configuration. In those cases an admin has to turn the setting on.